A subtitle-cleanup tool for video editors makes chat completions calls through an existing OpenAI integration. A customer asks whether Claude handles slang better, and the maintainer starts sketching an adapter layer to translate every request just to find out.

No adapter was needed for a first test. On February 27, 2025, Anthropic launched an OpenAI-compatible API endpoint for testing Claude models in existing OpenAI integrations. Only three values had to change:

1. The API key
2. The base URL
3. The model name

With those swapped, the subtitle tool's existing calls could run against a Claude model on the same sample files. The limit was scope: the compatibility layer supported core chat completions functionality. If the tool relied on OpenAI features outside core chat completions, the maintainer couldn't assume that the endpoint covered them.